A platform engineer, Olu, clones an unfamiliar repository and notices that its project settings point Claude Code's sandbox at a custom search binary. He wants to know whether a repository can swap in its own executable like that.

Claude Code 2.1.232 closed that route. The setting `sandbox.ripgrep`, which overrides the sandbox's ripgrep binary, was changed to be honored only from user settings, managed settings and `--settings`. Project settings can no longer override it, so the entry in Olu's cloned repository is not honored.

Overrides pushed from a server gained a check in the same release. The managed settings approval dialog began requiring approval for server-managed sandbox binary overrides, covering three keys:

```
sandbox.bwrapPath
sandbox.socatPath
sandbox.ripgrep
```

That dialog also started showing endpoint URLs and skipping routine OpenTelemetry options.